**Troubleshooting: the API returns an error for a structured outputs request**

Structured outputs on the Claude API lets a request carry a JSON schema for the reply (JSON outputs) or for tool input (`strict: true` on a tool). Some failures come from handling the schema and not from anything Claude generated. The status code or message points to the fix.

*429 or 529 before Claude runs.* The API can return either error while it compiles a JSON output schema. Retry later.

*400, schema rejected.* Remove the features that structured outputs doesn't support, along with any nonstandard keyword named in the error text. Most SDK helpers can transform a schema that uses unsupported constraints, which may spare you the manual edit.

*`Schema is too complex for compilation.`, or a complexity limit is hit.* Work through three strategies in order. Begin by marking only critical tools as strict, leaving simpler tools to Claude's natural adherence. Next, flatten the schema where you can, because deeply nested objects with optional fields compound the complexity. Finally, if many strict tools remain, spread them over separate requests or subagents. Claude 5.5 and earlier models have an additional remedy, which is to reduce the number of optional parameters.

Model generation matters elsewhere as well. Some causes of structured output problems differ on Claude 5.5 and earlier models, such as enum values returned with different capitalization, so note the model ID when diagnosing.

If a valid schema keeps causing trouble, [contact support](https://support.claude.com/en/articles/9015913-how-to-get-support) and include the schema definition.